The marketer at a five-person software company publishes a pricing explainer as a web page. Interested readers are potential customers, and she wants their details to land where the sales team already works, with nobody retyping them.

According to its Claude marketplace listing, the Send plugin can capture leads, meaning the details of prospective customers, and export them via webhook. A webhook is an automatic message that one service sends to another over the web. The destinations that the listing names are Slack, HubSpot, Clay, Apollo, Salesforce, Attio and a CRM (customer relationship management system).

Her team uses HubSpot and Slack, and both are on that list. She would create the explainer as HTML in Claude, publish it through Send as a sharable link, and use the webhook export to pass the captured leads along.